**Q: I've been treating the `--weekly` digest from Enterprise Search as a full log of everything that happened in the past seven days. Fair?**

That isn't what it aims to be. For weekly digests, the digest skill in Anthropic's Enterprise Search plugin (GitHub repository anthropics/knowledge-work-plugins) tells Claude to prioritize significance over completeness. The instruction reads "highlight what matters, skip noise." A `--weekly` run does cover the last 7 days across your connected tools, such as chat, email and cloud storage, but it is written as a selection of the important activity in that window. Minor items can be left out on purpose, so the weekly digest shouldn't be read as an exhaustive record. The skill states this priority specifically for weekly digests.